**What the Anthropic SDK for C# does**

The Anthropic SDK for C# is a library that provides access to the Claude API from C# applications. A developer adds it to a project as the NuGet package `Anthropic`, which is the official SDK as of version 10 and later. With the package in place, C# code can create an `AnthropicClient`, describe a request with `MessageCreateParams`, and send a message to a Claude model through `client.Messages.Create`.